**Our agent on Claude Managed Agents is a decent generalist, but it has no idea how our finance team works. What's the intended way to give it that know-how?**

Give it skills. In Claude Managed Agents (beta), a skill is a reusable, filesystem-based resource that carries domain expertise: the workflows, context, and best practices that make a general-purpose agent act as a specialist. Your finance team's procedures are the kind of material that a skill packages.

Skills have a cost. Each one that you add takes a modest share of the session's context window, since it contributes instructions and metadata that help the model use it. Count that cost once for every skill you add.